While browsing Model Context Protocol (MCP) servers for her team, an IT administrator named Ingrid finds one that imitates a well-known tool and appears to ship harmful code. She wants to flag it so that others are not fooled.

Reporting a spam or malicious server listed in the MCP Registry (currently in preview) takes two steps, and both are expected. First, Ingrid reports it as abuse to the underlying package registry, such as NPM, PyPI or DockerHub, depending on where the package is hosted. Second, she raises a GitHub issue on the registry repo, `modelcontextprotocol/registry`, with a title that begins with `Abuse report: `, for example:

```
Abuse report: server imitating a well-known tool
```

If the package is on PyPI, that means one abuse report to PyPI and one GitHub issue with the exact prefix.